**TypeScript Agent SDK: `query` in an untrusted directory**

The `query` function from `@anthropic-ai/claude-agent-sdk` accepts `cwd` and `settingSources` in its `options`. Setting `settingSources` to `["user"]` makes the session skip the directory's settings, hooks, and `.mcp.json` servers. User-level hooks and MCP servers still run there, and Claude can still read and act on the directory's files.

```typescript
import { query } from "@anthropic-ai/claude-agent-sdk";

for await (const message of query({
  prompt: "What files are here?",
  options: {
    cwd: "/path/to/untrusted-project",
    // Skip the directory's settings, hooks, and .mcp.json servers
    settingSources: ["user"],
  },
})) {
  console.log(message);
}
```